**Claude Tag's service-account identity**

Claude Tag's service-account identity determines how Claude appears when it acts from a channel session. In Slack, its posts come from the Claude app. On GitHub, commits and pull requests show the Claude GitHub App, and each pull request links back to the Slack thread it came from. In any other connected service, Claude's actions are listed in that service's audit log under the service account an admin provisioned.